Getting skills running on a personal Claude account (Free, Pro, Max, or Ultra) involves two screens. Turning on example skills and uploading your own happens in Customize > Skills. Those skills, which add specialized knowledge and workflows to Claude, depend on code execution, so first open Settings > Capabilities and make sure the relevant option is enabled. Depending on the layout you see, that option reads "Create and edit files" (the updated Settings layout) or "Code execution and file creation."